**Q: Does compaction affect Claude Code hooks? And what are hooks good for?**

A: Hooks bypass compaction entirely. They fire on lifecycle events, and their configuration lives outside the main context, so Anthropic rates their context cost as low. Some output may still return to the context, such as blocking errors.

Anthropic recommends hooks for deterministic automation. The examples in its June 2026 article on steering Claude Code are running linters, posting to Slack on completion, blocking commands, and backing up chat history on the `PreCompact` event.